Switching a Claude Enterprise chat export from creation order to update order affects more than one parameter. The old `after_id` cursor is opaque and belongs to the sort it came from, so reusing it yields a 400 error. Any `created_at.*` bound, which suits the default `order_by=created_at`, has to give way to an `updated_at.*` bound for `order_by=updated_at`. Neither order permits `before_id` or `project_ids[]`. These limits apply to the Compliance API's organization-wide List chats query, the form that omits `user_ids[]`.